**Q: I use a second model to score outputs in my Claude eval. Do its tokens go into each variant's cost total?**

Keep them apart. A model that scores outputs is called an LLM judge, and its cost belongs in its own fields on each result row, for example `judge_model` for the model that did the judging and `judge_usage` for the tokens it consumed. If you fold judge spend into the same number as the cost of the model under test, it can hide the cost difference between variants or dampen it so the gap looks smaller than it is. With separate fields, the variant's cost column reflects the variant, and the grading spend is still on record.